**Q: What does Anthropic's "The AI investment firm" cover, and what is it based on?**

The guide covers two things: best practices for adopting AI at an investment firm, and the work that Claude takes on for each team. Anthropic says the material comes from its own work with buy-side firms. In the guide's words, "we draw from our work with buy-side firms to outline best practices for AI adoption, and the work Claude takes on for each team." A reader at an investment or trading firm can therefore expect both general adoption advice and a team-by-team account of the tasks Claude handles.